**Which email do I type in to log in to the Anthropic organization behind Claude Models on Google Cloud (Anthropic managed)? The contact address from setup?**

Neither that address nor any other will work, because email sign-in isn't available for this organization. With Claude Models on Google Cloud (Anthropic managed), you enter through Google Cloud: go to the Claude page in the Google Cloud console and click **Open Claude Console**. Google Cloud IAM decides who gets in. Among the three predefined roles (`roles/claude.viewer`, `roles/claude.user` and `roles/claude.admin`), only `roles/claude.admin` granted on the project lets you open the Claude Console.